**Q: I've got the Anthropic Go SDK installed and I assumed `WithAPIKey` lived in the main package next to `NewClient`. Where do the client options actually come from?**

They live in a separate `option` package, so code that configures the client needs two imports. The main import path provides the package named `anthropic`, which holds `NewClient` and the Claude API request types. Client options such as `WithAPIKey` and `WithHeader` come from the `/option` path beneath it:

```go
import (
    "github.com/anthropics/anthropic-sdk-go/v2"
    "github.com/anthropics/anthropic-sdk-go/v2/option"
)

client := anthropic.NewClient(
    option.WithAPIKey("your-api-key"),
)
```

Notice the prefixes in the call: `anthropic.` for the constructor and `option.` for the setting passed into it. Both import paths include `/v2`.